**Custom roles and Claude Data on Enterprise plans**

Custom roles let owners on Claude Enterprise plans limit Claude Data to specific groups. Claude Data is the feature that answers questions about company data with dashboards, data stories, narrated short videos, and letters. Owners and Primary Owners manage the feature itself in Organization settings > Artifacts, under **Templates**, and custom roles narrow down which groups in the Enterprise organization have it.